**Q: What's at the top of an outreach draft from the outreach-composer skill?**

Three things: a heading and two labeled lines. The output template for outreach-composer, a skill in Anthropic's Small Business plugin, starts like this:

```
## Outreach — <who it's for>

Voice: <one line on what was matched, or that a profile was just built>
Hook:  <the specific thing this is grounded in, and its source>
```

The heading names who the outreach is for. The "Voice:" line takes one line to say what writing voice was matched, or that a voice profile was just built. The "Hook:" line gives the specific thing the outreach is grounded in, along with where that came from. In the template's made-up example, the hook reads "Permit filed for the Kellogg Street building, Mar 14 (county records)."